Two engineers on a podcast show-notes product disagree in code review. One has written a handler that collects all of Claude's tool requests, runs them and assembles the reply message. The other thinks this is code nobody should have to maintain, since their tools only look up guest bios and episode links.

For most applications the second engineer is right: the recommended choice is the SDK Tool Runner. It handles responses containing multiple tool calls (parallel tool use, on by default in the Claude API) and formats the results, so the team doesn't write that handling.

The manual pattern is for cases that need direct control over how the calls run, such as custom batching, ordering or error handling. A team going manual takes on the formatting itself: one `tool_result` per `tool_use` block, all in a single user message, ahead of any text.